Whose name goes on an approval? Claude is told to ask rather than take it from the account. Two related rules cover other outputs: memory blocks go where the plant's memory lives, and a record passed on to another skill gets saved and summarised instead of being pasted as raw YAML. All three appear in the output rules of `trade-study-report`, a skill in the Claude for Manufacturing plugin, which defers to the shared `replies.md` file.